**Q: We hand an agent the same multi-step job every week and describe it a little differently each time. How do we make it consistent?**

Write the job down as an Agent Skill. Repeatable workflows are one of the things the format provides: it turns a multi-step task into a consistent, auditable procedure. You put the steps in the instructions of a `SKILL.md` file inside a skill folder, along with a `name` and a `description`. When a task matches that description, the agent reads the instructions and follows them. Skills are version-controlled folders, so the procedure exists as files that your team maintains in one place instead of being retyped each week.